**A summarizer bolted onto a live chat**

An all-day pair-programming assistant streams Claude's replies into an editor. When a session gets long, a side script pauses everything, writes a recap and restarts the conversation. The developer wants to drop the script but keep replies streaming.

Compaction in the Claude API is the feature to consider for these long sessions. It is set up with a trigger config, the configuration for how compaction gets triggered. It can be used while streaming, so the editor's live output and Compaction can coexist.

Two conditions need checking first. Compaction has a set of supported models, so the developer must confirm that the assistant's model is among them. It also has beta headers to account for in requests. With those confirmed, the remaining work is writing the trigger config and testing the streaming code with Compaction in use.